**Q: I resolved the review thread on my PR, so the finding should be closed. Why does the Claude Approvals check still not pass?**

Resolving the thread yourself may not count. The policy for Claude Approvals, the GitHub check that reports who still has to approve a pull request, can have a `findings` list, and you should check whether that list names you.

There are two ways to close the finding. You can push a fix for it, or you can ask someone who is on the `findings` list to resolve the thread.